Two conditions determine whether a Team or Enterprise member can choose for themselves to have Claude remember context across chats. First, the feature must not be turned off for the whole organization. Second, and only on Enterprise plans, anyone with their role set to Custom must hold a custom role that includes it. Once those conditions are met, the member is free to switch Claude's memory on or off for their own account.